**Hourly browser logins on a Claude apps gateway**

Developers who repeat the browser login every hour to use Claude Code through a Claude apps gateway may be behind an identity provider that can't issue refresh tokens. Without those tokens the gateway has no silent renewal, so an expired session means logging in again. A longer session spaces the logins out, and the setting to raise is `session.ttl_hours`, to `8` or `12`. Weigh the trade-off first: someone disabled in the identity provider retains access until that longer time-to-live runs out.